Roughly 4–10x more durable code came from regular and power Claude users than from non-users, while the heaviest Claude use brought about 9x higher churn. Both figures come from an internal cohort study at Deepgram, the speech-AI company, which grouped developers by Claude usage. In that study, "durable" meant code that remained in the codebase and was not replaced later. Because of the churn finding, Deepgram raised the test-coverage bar for code Claude generates.